"Which address do I give Claude so it can reach our virtual machine?" The question comes from a developer at a ferry operator who wants timetable changes entered into a desktop scheduling app.

There is no address to give. With the computer use tool (`computer_toolset_20260801` on the Claude API), Claude doesn't connect directly to the sandbox. Her own application sits in the middle and does four jobs in order:

1. It receives Claude's tool use requests, which are `tool_use` blocks carrying `"toolset_name": "computer"`.
2. It translates them into actions in the computing environment.
3. It captures the results, such as screenshots and command outputs.
4. It returns those results to Claude, as one `tool_result` block for each `tool_use` block in a new `user` message.

A click on the timetable happens only because her code performed it.